An on-call engineer is scripting cleanup for a code-review agent that was just reactivated. His loop interrupts each session and reads its events, but he needs a precise rule for when to quit.

On a self-hosted Claude Managed Agents server, ending unfinished turns after an unpause means that an administrator sends `user.interrupt`, waits a few seconds, reads the status, and lists events with `order` set to `desc`. He repeats this for a session until either condition holds:

* The session is `idle`, and no `session.thread_status_running` event is newer than the last interrupt.
* The session is `idle`, and its newest `session.status_idle` event has a `stop_reason.type` of `budget_reached`.

Seeing `idle` alone doesn't satisfy either rule. His applications and workers stay held back throughout, and he starts them again only after the last session is done.